Activity, as the Enterprise plan's **Retention period for Claude Tag sessions** setting counts it, is a message, reaction, edit, or button click that reaches Claude, or work Claude does in the session. Viewing a session in Slack doesn't count. The setting deletes a Claude Tag session after the chosen number of days without such activity. When Claude starts a separate session for part of a task, that session counts only its own activity, so it can be deleted while its thread is still in use.